**Draft decisions and where they are stored**

The README of the Prior Authorization Review skill in anthropics/healthcare states that its output is a draft needing human review, and that by default the AI proposes APPROVE or PEND and never DENY. The stored field still lists all three values:

```json
"decision": "APPROVE/DENY/PENDING",
"confidence": "HIGH/MEDIUM/LOW",
"confidence_score": 0-100,
```

Next to these sit a `rationale`, a `criteria_met` tally written as N/N and a `gaps` list of missing documentation. Together the six fields form the `recommendation` object of `waypoints/assessment.json`.